**What do the three input counters in `response.usage` mean?**

*New to prompt caching on the Claude API. I expected one input token number and see several. What does each cost me?*

Each counter covers tokens that were handled, and priced, in a different way:

```typescript
console.log(response.usage.cache_creation_input_tokens); // written to cache
console.log(response.usage.cache_read_input_tokens);     // served from cache
console.log(response.usage.input_tokens);                // uncached
```

`cache_creation_input_tokens` counts tokens written into the prompt cache, at roughly 1.25x cost. `input_tokens` counts uncached tokens, which are charged at full cost. `cache_read_input_tokens` counts tokens served from the cache at a reduced price. That read price differs by model, so use the rate for the model you call, not one figure for all. The fields are on the response that `client.messages.create` returns in the TypeScript SDK.